**Our Claude Enterprise org sits under a parent organization along with several others. I figured each of us flips on the Compliance API separately. Right?**

That isn't how it works for linked organizations. When a Claude Enterprise organization is linked to a parent organization, the parent organization's Primary Owner enables the Claude Compliance API, and that setting applies to every linked organization. Your request should go to that person, who turns it on from Organization settings > API. Access keys, which you create before connecting a security platform, have their own scoping: the Primary Owner can create one covering every linked organization, and Owners can create keys limited to their own organization.